A game studio's build assistant, running on Claude Managed Agents (beta), publishes builds through a custom tool that needs a producer's sign-off. The self-hosted worker is set up so that scripts can use its cloud credentials, and the developer cannot change that.

The exposure matters because a script with those credentials, an API key or a Claude API access token can send the `user.tool_confirmation` event that approves its own call. Anthropic's reference custom tool loop for Python treats the first processed confirmation as the decision, no matter who sent it.

When such credentials can't be kept away from scripts, the client keeps its own record. It saves the producer's answer first and sends the confirmation afterwards. For a call whose `evaluated_permission` is `ask`, it then runs the publish function only if the saved record allows it. An allow seen in the session's events is not sufficient alone.